**Q: I've compounded investigational drugs for years. How much detail on getting a dose ready does Anthropic's clinical-trial-protocol skill ask for?**

The preparation instructions in protocol Section 6.3 of this skill (anthropics/healthcare repository) have six items. Reconstitution, where applicable, covers diluent type and volume, mixing instructions, final concentration and stability after reconstitution. Dilution, also where applicable, covers final volume, compatible diluents such as 0.9% NaCl or D5W, and incompatibilities. Special handling includes cytotoxic precautions, biohazard handling and personal protective equipment (PPE). The preparation area is named, such as a biological safety cabinet or sterile compounding area. Visual inspection describes appearance after preparation, with rejection criteria such as particulates or discoloration. Finally, labeling lists the required label elements.